Finding out which workspaces a user has on Lumin calls for the tool `get_workspace_list_of_user_on_lumin`, which lists them. When the need is the user's profile instead, the tool to use is `get_lumin_user_information`. These two account tools are among the seven provided by the Lumin extension in the Claude marketplace.